Late on a Sunday, a long-term substitute shares the regular teacher's reading lesson with Claude so it can be adapted for three ability levels. The file turns out to be unreadable. His concern is that he might get back polished materials built on a lesson the class was never going to have.

The English language arts (ELA) reference of Anthropic's `k12-lesson-differentiation` skill rules that out. If an uploaded file is unreadable on the first attempt, it tells Claude to surface the error clearly and ask the teacher to re-share it. If he had sent a link instead, and the fetch failed or returned unusable content, Claude is to surface that error clearly and ask him to paste the lesson text or upload the file.

Both cases end with the same instruction: "Do NOT silently fabricate a lesson."